Misrouted and unclassified support tickets have to be handled by hand. Outliers and ambiguous tickets often end up that way under traditional ML (machine learning) systems, which frequently assign the wrong class or fall back on a catch-all category. Reading the context and nuance of a ticket more accurately can potentially shrink that manual workload. Teams looking for this ability in edge cases can use Claude as the ticket classifier.